**I fixed our app's settings in the Claude Console after an `unauthorized_client` refusal, retried the token exchange straight away, and it was refused again. Do I need to bother the customer for a second approval?**

Not yet. With Claude Platform OAuth linked billing (beta), a saved Console change can take a few minutes to reach `auth.claude.com`, so a second refusal may only mean that your fix hasn't arrived. Wait and try again.

Keep using the authorization code you already hold, because an `unauthorized_client` refusal from the code exchange doesn't use it up. The limit is time: the code lasts 5 minutes. Should it expire before an exchange succeeds, send the customer to approve again.